Several partner shops feed shirt mockups into a print-on-demand service, which asks Claude where the logo sits. Now and then a partner sends a huge file, the request succeeds, and the misplaced logo shows up only after printing. The developer wants such requests to fail at once.

An image over the model's limits is normally downscaled without notice, and Claude's coordinates then refer to the smaller copy. Adding this field to the image block in the Claude API request changes that:

```json
"transformations": {"oversized_image": "error"}
```

With the field set, an image that would be resized gets a 400 response naming the size that fits. The service can shrink the mockup to that size and send it again. The limits are 2576 px and 4784 visual tokens for Claude 4.7 and later models, and 1568 px and 1568 tokens for all other models.